**Got `invalid_grant` after resending a linked client through approval. Did I just break their link? The scopes were `billing:attribution offline_access` both times.**

The link is intact. In Claude Platform's Linked billing (beta), the connection between a customer's Claude organization and your user profile survives this error. When it already has `billing:attribution offline_access` and the customer approves those same scopes again, the code exchange returns `invalid_grant`, and the connection stays as it was.

What you don't get is new OAuth tokens. If you need them, unlink the customer and have them link again. A connection with `billing:attribution` alone behaves differently: approving that scope again returns the same connection ID and a new access token.